Extending a Claude-based application with custom tools or with web search is done through Claude's tool use capabilities. An engineer who wants guided practice in integrating those capabilities and implementing tool calling with the Claude API will find the topic in a Claude Academy course titled "Building with the Claude API". That course assumes Python proficiency and carries a notice that it is retiring soon.